**Vendor risk review in Claude Cowork**

Vendor risk review is a Claude Cowork use case for operations teams, with an estimated time of about 10 minutes. Claude takes a vendor's documents, such as its SOC 2 report, security questionnaire responses and contract terms, and scores them against the company's own risk framework. The output is a review memo that recommends go or no-go on the vendor and lists the mitigations that are required.